**Position decides how much thinking is lost**

The earlier an edit falls in a request, the more existing thinking blocks it affects on a Claude model with preserved thinking, such as Claude Haiku 5.5. Since `system` and `tools` precede everything, altering either invalidates all thinking written so far. Editing the message in turn 2 spares turn 1's thinking and invalidates the rest. A new message added at the end has no thinking after it, so nothing is invalidated. Thinking ahead of a change and thinking generated after it both remain valid. This is how the prefix check scopes a change.